Claude Tag's per-service connection guides are step-by-step setup instructions written for admins. Every guide handles a single service and walks through three things: creating the credential under a dedicated identity, knowing what to paste into the connect form, and setting the **Allowed websites** value, which is the URL that must be allowed for that service. An admin who wants to connect Datadog or Notion to Claude Tag, for instance, follows the guide for that particular tool.